**Progress updates across cloud providers**

Teams on AWS, Google Cloud or Microsoft Foundry can get Claude's thinking progress updates in beta, as can direct users of the Claude API. AWS customers have three routes: Claude Platform on AWS, Amazon Bedrock, and Amazon Bedrock (bedrock-runtime). Both the Google managed and the Anthropic managed versions of Claude Models on Google Cloud are covered. A bedrock-runtime caller opts in through the request body, where an array field called `anthropic_beta` carries the beta name, `thinking-display-updates-2026-08-18`:

```json
"anthropic_beta": ["thinking-display-updates-2026-08-18"]
```